Before a school board votes on later start times, a policy analyst named Dwayne must hand over a table of the evidence and a short summary. Board members have said that they will want to open the underlying studies themselves, so every row has to lead back to a real paper.

Consensus suits this job. It is a connector in the Claude marketplace that gives Claude access to peer-reviewed scientific literature, and it can ground summaries, literature reviews, and evidence tables in citable sources. Each paper comes with a link to it on consensus.app. Dwayne asks his question about start times in plain language, builds the evidence table and summary from the studies that Consensus returns, and keeps the consensus.app links so that board members can follow each one.